Someone at a retail chain keeps a spreadsheet of which engineering access groups have their own Claude Code rules. It goes stale every month, and Aisha, who inherited it, would rather generate the overview from code.

The Anthropic TypeScript SDK has a listing call for this. Claude Code managed settings held per RBAC (role-based access control) group are listed with `list` on the beta resource `client.beta.organization.claudeCode.managedSettings.rbacGroups`. It takes no group ID, only request parameters, and sends GET to `/v1/organizations/claude_code/managed_settings/rbac_groups`.

```typescript
const page = await client.beta.organization.claudeCode.managedSettings.rbacGroups.list({ ...params });
```

The result is a `BetaClaudeCodeRBACGroupManagedSettingsSummariesPageCursor`, a cursor-paginated page whose items are summaries. For one group's `BetaClaudeCodeRBACGroupManagedSettings`, Aisha calls `retrieve(rbacGroupID, { ...params })` on the same resource.